A command-line tool for warehouse supervisors should print an agent's activity as it happens. The developer works in Go, and he guesses method names by capitalising the ones in a colleague's TypeScript code. `send` became `Send` without trouble, but `Stream` is reported as undefined.

Capitalising fails here because the Go SDK for Claude Managed Agents (beta) calls its event stream method `StreamEvents`. The name applies at both levels where events can be streamed:

```go
client.Beta.Sessions.Events.StreamEvents
client.Beta.Sessions.Threads.Events.StreamEvents
```

The Python and TypeScript equivalents are `client.beta.sessions.events.stream` and `client.beta.sessions.threads.events.stream`. Two other Go names also resist direct translation: on resources such as sessions, `create` becomes `New` and `retrieve` becomes `Get`.